A research lab's experiment logs record which Claude model produced each result, but Meera Hakimi notices that her scripts were configured with an alias, a shorthand name that stands in for a model. The logs therefore hold the shorthand, and she wants the actual model ID next to each run.

She does not need a lookup table of her own. The Claude Models API serves two purposes through its beta Get a Model endpoint, `GET /v1/models/{model_id}`: it tells you about a specific model, and it resolves a model alias to a model ID. Meera passes the alias as `model_id`, and the `id` field of the response gives the model ID she can log.

```bash
curl https://api.anthropic.com/v1/models/$MODEL_ID \
    -H 'anthropic-version: 2026-10-21' \
    -H "Authorization: Bearer $ANTHROPIC_API_KEY"
```

Here `MODEL_ID` holds her alias.